**Exit code 127 and rewrites from multiple hooks in Claude Code**

An error warning that a hook's check may not have run was introduced on November 16, 2026, in Claude Code 2.1.326, for hooks that exit 127. That release also dealt with tool calls answered by more than one hook: a rewritten input supplied as `updatedInput` was preserved better and took effect in more situations. Each of these changes applied to the PreToolUse hook type.